A podcast platform's show-notes generator works with `claude-sonnet-5-6`. When the developer switches the model to `claude-opus-5-6`, the request fails with a 404 `not_found_error`. She adds a retry loop and starts questioning her Google credentials, but the error repeats.

Her service uses Claude Models on Google Cloud (Anthropic managed), the Claude API that Anthropic operates and customers reach through a Google Cloud project. There, a 404 `not_found_error` for a model means that the organization doesn't have access to that model. The remedy is to use another model, so she removes the retry loop and returns to `claude-sonnet-5-6`.

The ID format wasn't at fault: this platform uses the Claude API's model IDs, with no prefix and no `@` date separator. Problems on Google's side, such as a missing `roles/claude.user` role or a disabled `claude.googleapis.com` service, are the things to check for a 403.